**Checking who can see a published skill or plugin**

An entry accepted into the organization library is visible either to the entire organization or only to chosen groups. Anthropic's Compliance API reports the first as "organization" and the second as "groups", with the groups named in `installation_preference_group_ids`. A reading of "unspecified" appears when the submission was denied, or when an accepted update left an existing entry's visibility as it was. These values are found in `GET /v1/compliance/activities`, on `org_library_submission_resolved` records, in the `audience` field.